**Q: I cloned anthropics/claude-agent-sdk-demos and the research agent has a skill folder called "pdf". What is it for?**

It is a skill named `pdf`, defined in `research-agent/.claude/skills/pdf/SKILL.md` in Anthropic's claude-agent-sdk-demos repository. Its description calls it a "Comprehensive PDF manipulation toolkit for extracting text and tables, creating new PDFs, merging/splitting documents, and handling forms."

The description also says when it applies: when Claude needs to fill in a PDF form, or to programmatically process, generate or analyze PDF documents at scale. The research-agent demo it belongs to is a multi-agent system that researches a topic and generates PDF reports. The skill's license is proprietary, and the complete terms are in LICENSE.txt.